**Worked example: saving an agent's plan for review**

A developer runs a Python Claude Agent SDK agent on `claude-opus-5-5` with `permission_mode="plan"`, so the agent proposes an engineering restructure and executes none of it. The CEO wants to read the plan before approving it. The developer uses `save_plan_to_file` from the Claude Cookbook chief of staff notebook (September 2025).

That notebook's extraction helpers each hand back a tuple, `(plan_text, source_description)`. Here the plan was found between `<plan>` tags in the streamed text, so the description is "message stream". Untagged streamed text would have been marked "full message content (fallback)", and a plan taken from a Write tool call "Write tool capture" or "Write tool capture (no XML tags)". Both items go to the save helper.

```python
def save_plan_to_file(
    plan_content: str,
    plan_source: str,
    model_name: str,
    prompt_summary: str,
    output_dir: str = "chief_of_staff_agent/plans",
    title: str = "Agent Plan: Engineering Restructure for AI Focus",
) -> Path:
    plans_dir = Path(output_dir)
    plans_dir.mkdir(exist_ok=True)
    timestamp = datetime.now().strftime("%Y%m%d_%H%M%S")
    plan_file = plans_dir / f"plan_{timestamp}.md"
    with open(plan_file, "w") as f:
        f.write(f"# {title}\n\n")
        f.write(f"**Created:** {datetime.now().strftime('%Y-%m-%d %H:%M:%S')}\n")
        f.write(f"**Prompt:** {prompt_summary}\n")
        f.write(f"**Model:** {model_name}\n")
        f.write(f"**Plan Source:** {plan_source}\n\n")
        f.write("---\n\n")
        f.write(plan_content)
        f.write("\n\n---\n\n")
        f.write("*This plan was generated in plan mode and has not been executed.*\n")
    return plan_file
```

A save at 14:30:05 on September 12, 2025 creates `chief_of_staff_agent/plans/plan_20250912_143005.md` and returns its `Path`. The plans folder is made with `mkdir(exist_ok=True)`, so a folder that is already there causes no error. The CEO opens the Markdown file and sees the title, then four metadata lines: Created, Prompt, Model and Plan Source. The plan follows between two horizontal rules, and the last line reads "This plan was generated in plan mode and has not been executed."